**How to log failed federated token exchanges across several SDK languages**

A fleet written in several languages needs one log format for failures of Workload Identity Federation, the Claude Platform feature that exchanges an identity provider's JWT for a short-lived token at `POST /v1/oauth/token`.

1. **Handle the right type.** The Anthropic SDK reports a failed exchange as `WorkloadIdentityError`, with these variants: `Anthropic::Credentials::WorkloadIdentityError` in Ruby, `error` in Go, `UnexpectedStatusCodeException` in Java, `WorkloadIdentityException` in C#, and `OAuthException` in PHP.

2. **Record the status and the details.** Each type gives the HTTP status and the error details from the response body.

3. **Make the request ID field optional.** The C# and PHP SDKs do not give it. The others place it on the error, in the exception's response headers, or in the error's message.

4. **For a `400 invalid_request_error`, log the whole message.** It names the problem directly: a malformed `federation_rule_id` (check the `fdrl_` ID), a missing required field, or a `workspace_id` that is neither a well-formed `wrkspc_...` ID nor the literal `default`. For that last case the message states the expected format.

5. **For a `401 authentication_error`, log a pointer.** The message is always `Authentication failed`, so add the address of the Claude Console's authentication history, which holds the deny reason: `https://platform.claude.com/keys/workload-identity?tab=history`.

6. **Keep fixes for known reasons beside the alert.** The reason `workspace_id_required` means that the federation rule is enabled for all workspaces or for more than one, and the request named none. With an SDK, set `ANTHROPIC_WORKSPACE_ID` to the `wrkspc_...` ID. On a raw request, send the `workspace_id` body field. With the `ant` CLI, put `workspace_id` in a federation profile and set `ANTHROPIC_PROFILE` to that profile's name.